Once its bulk job showed as finished, a knitting-pattern store marked all 5,000 patterns "rewritten" and moved on. A week later, customers found some still in the old wording.

An ended Message Batches API batch is done processing, but each request in it has its own outcome, and there are four. Go SDK code separates them with a type switch on every `result` from `ResultsStreaming`:

```go
switch r := result.Result.AsAny().(type) {
case anthropic.MessageBatchSucceededResult:
    fmt.Println(result.CustomID, "blocks:", len(r.Message.Content))
case anthropic.MessageBatchErroredResult:
    fmt.Println(result.CustomID, r.Error.Error.Type, r.Error.Error.Message)
case anthropic.MessageBatchCanceledResult:
    fmt.Println(result.CustomID, "canceled")
case anthropic.MessageBatchExpiredResult:
    fmt.Println(result.CustomID, "expired - resubmit")
}
```

Only the succeeded case should mark a pattern as rewritten. Expired requests get resubmitted. An errored request with type `"invalid_request_error"` needs fixing before it goes back in, and canceled ones are recorded so that none go unnoticed.